Tidy by habit, the developer of a sheet-music practice assistant wrote a cleanup job that removes each uploaded file as soon as Claude's first answer arrives. He reasons that the server already has the conversation, so the file has done its work.

The assistant uses message threads, a beta of the Claude Messages API (header `message-threads-2026-08-12` on every request). The first request carries `"thread": {"type": "create"}`, and later requests send only the messages since the previous response. A thread holds files by reference, though. It points to each file, so every file the conversation uses must be kept available, including one that appeared only in the opening turn and is never mentioned in a continue request.

The cleanup job should wait until the practice conversation is over instead of running after the first reply.